The Corporate Development (Corp Dev) template of the S&P Global tear-sheet skill, which produces a profile of a potential acquisition target, sets its page budget as "Target: 2 pages." A Corp Dev profile can fill both pages with substantive content. It must not spill onto a third page unless the user explicitly requests a longer format. If the content exceeds 2 pages, the template supplies an ordered list of cuts to follow.